Warp's self-improving agent loop, built with Agent Skills on the Claude Platform, ends with a person. After the improver agent opens a pull request editing a skill (a file that encodes an agent's knowledge), a human reviews, approves and merges it. In the issue triage case, the next run of the triage skill inherits the new knowledge. That final human step closes the loop and keeps a person in control of what actually changes.